**Worked example: a payment failure question and the Chargebee plugin for Claude**

Suppose a member of a revenue team has connected Claude to Chargebee through the Chargebee plugin and types, "What patterns show up in our failed payments?" The question needs no special syntax. According to the plugin's Claude marketplace listing, billing questions can be asked in natural language and are answered immediately. Payment failure patterns are one of the topics the listing names, alongside renewal risk, credit note gaps, trial conversion and LTV (lifetime value) by billing cadence.

A question like this can touch several kinds of record, and the plugin has tool groups named for three of them.

For subscriptions:
- `subscription_lookup-list_subscriptions_tool`
- `subscription_lookup-list_subscriptions_for_customer_tool`
- `subscription_lookup-retrieve_subscription_tool`

For invoices:
- `invoice_lookup-list_invoices_tool`
- `invoice_lookup-list_invoices_by_subscription_tool`
- `invoice_lookup-list_invoices_by_customer_tool`
- `invoice_lookup-retrieve_invoice_tool`

For payment intents:
- `payment_intent_lookup-retrieve_payment_intent_tool`

That makes three subscription tools, four invoice tools and one payment intent tool. The tools are grouped here by name only, not in any calling order.

The listing also explains why an answer can draw on different records at once. It attributes this cross-referencing to Chargebee's single linked data model, which it says holds the full commercial event chain. The parts of that chain it names are payment events, plan changes, invoice records and cancellation reasons, and it states that all of them are connected and all carry timestamps.